When Claude finds `[not run: blocked by hook: <reason>]` inside a loaded skill in Claude Code, one of the skill's injected shell commands was stopped before it ran, and that text took the place of its output. The skill itself was not cancelled. The block came from a hook that exited with code 2, answered `permissionDecision: "deny"`, or answered with a top-level `decision: "block"`. The event on which that hook is registered is `PreSkillShellCommand`, available from v2.1.332.